Claude for Manufacturing's `custom-connector` skill, which connects the plugin to plant systems that have no vendor MCP server, sets three handling rules for Claude. A record handed to another skill is saved and summarised, never pasted as raw YAML. Memory blocks are written where the plant's memory lives. The name on an approval is asked for, never taken from the account. The skill attributes all three rules to the plugin's shared file `../../shared/replies.md`.